An engineer reviewing a colleague's schema edit has described the problem purely as a code change, and the author replies, "What would anyone running this actually notice?" REVIEW.md in the anthropics/terraform-provider-anthropic repository, which governs review of the Anthropic Terraform provider, answers that by requiring a breaking-change finding to say what an existing user sees in Terraform's terms. It lists the symptoms to describe:

- the validate or plan error
- the state decode error
- `# forces replacement`
- a plan that is never clean
- a silent change at apply

If the edit adds `RequiresReplace`, the engineer writes that users see `# forces replacement`. If it retypes an attribute without a schema `Version` bump and a `StateUpgrader`, he names the state decode error that existing resources can hit.